**What happens when a Claude Code guard hook fails**

A `tool.call` hook written to block commands does not block anything if it throws an error or runs out of time. Claude Code skips the failed hook, and the command goes ahead on the path it would take without the mod. Mod authors who want a failure to end in refusal attach an extra handler to the value returned by `on`, the function that registers the hook. That handler is `.catch`, and it is separate from any `catch` block inside the hook.